**How `auth.claude.com` checks `redirect_uri`**

`redirect_uri` passes in Claude Platform OAuth (beta) only when it exactly equals one of the app's registered URIs; prefix and wildcard matching don't exist. A single exception covers local development: a URI registered with an asterisk as its port accepts any port.

```
Registered: http://localhost:*/callback
Matches:    http://localhost:5173/callback
Matches:    http://localhost:9000/callback
```

For a `redirect_uri` that matches nothing registered, `auth.claude.com` doesn't redirect the browser, which means it delivers no error to that address.